**Every session browser example I've found for the Claude Agent SDK is Python, and our whole stack is TypeScript. Is listing and forking sessions Python-only?**

No. The TypeScript package, `@anthropic-ai/claude-agent-sdk`, has the same session management API as the Python `claude-agent-sdk` package. The difference to watch for is naming: TypeScript uses camelCase where Python uses snake_case. Python's `list_sessions()`, which returns past sessions for a project, is `listSessions`, and Python's `fork_session()`, which copies a session into a new branch, is `forkSession`. The other session functions are named in camelCase too, so the list, read, organize and fork design from the Python examples carries over to a TypeScript app.